**I was told SDK clients send a request once and leave retrying to you. True for Claude in Java?**

That is not how the Anthropic Java SDK behaves. By default it retries certain errors up to two times, which makes three attempts in all. Retryable errors include connection errors, timeouts, and HTTP 408, 409, 429 and 5xx responses. To pick another count, call `maxRetries` on the client builder:

```java
import com.anthropic.client.AnthropicClient;
import com.anthropic.client.okhttp.AnthropicOkHttpClient;

AnthropicClient client = AnthropicOkHttpClient.builder()
    .fromEnv()
    .maxRetries(4)
    .build();
```

This client allows up to four retries. If you planned to wrap calls in your own retry loop, account for the attempts that the SDK already makes.